**What Claude can analyze through the Microsoft 365 connector**

The Microsoft 365 connector, which links Claude to tools such as Outlook calendar and email, lets Claude search the connected tools simultaneously. Asked to review a week, Claude can identify the meetings that need preparation and the ones where the user is making decisions. It can show where the user is overbooked, where real focus time exists, and which scheduling problems need fixing now. It can also show how the schedule and the user's communications relate to each other.